Turning what people say in meetings into insights that are structured and ready to act on, so that teams save hours and stop losing knowledge to information silos, is the job of a meeting intelligence product that Anthropic profiled in one of its Claude Platform customer case studies. The company behind it uses Claude as the foundation for this work. That company and its platform are both called Circleback.